Ten minutes before a client call, construction project lead Omar needs to know how far along the permit work is. A chat thread says one thing and the team's task board says another.

A question like "What's the status of..." is a status query in Anthropic's Enterprise Search plugin. The plugin's source-management skill ranks the task tracker, written as the placeholder `~~project tracker`, first for these, because it holds the authoritative status. Chat comes second for real-time discussion. Cloud storage is third with status docs and reports, email fourth with status update emails, and the wiki fifth with project pages. The skill tells Claude to use this order to weight results rather than to skip sources. In Omar's case the task board entry carries the most weight, while the chat thread still counts as the second-ranked input.